Telling whether an Anthropic telemetry destination has had a successful delivery since its last failure takes a comparison of two timestamps: it has when `last_success_at` is later than `last_error_at`. The presence of an error message does not settle the question, since a success leaves the recorded failure in place. That record is the pair `last_error` and `last_error_at`, which always change at the same time and are read through the Anthropic Terraform provider's `anthropic_beta_telemetry_destinations` data source.